**Briefing for supervising counsel: limits and warnings in /deposition-prep**

*Subject.* The `/deposition-prep` skill in the litigation-legal plugin, published in Anthropic's claude-for-legal GitHub repository. At Step 4 of its workflow, Claude writes a deposition outline from a markdown template.

*Labeling.* The outline opens with a work-product header. The header is drawn from the "## Outputs" section of the plugin config, and it differs according to the user's role.

*Privilege.* A notice at the end calls the outline privileged or work-product material. Because it is assembled from case materials and work product, it inherits their protection status. The notice directs the user to keep it in the privileged-materials folder, to mark it appropriately and to decide deliberately before passing it to co-counsel, the client or experts. Sending it outside the privilege circle can waive protection.

*Authority.* A second notice states that an AI model generated the outline's case law and rule citations, which cover FRCP 30, state equivalents, local rules and standing orders. Each must be verified for currency and scope against Westlaw, CourtListener or the user's research platform before use at the deposition. Tags like `[Westlaw]` and `[web search — verify]` identify a cite's origin, and those marked `verify` come first in the check because their fabrication risk is higher.

*Scope.* The skill names three things that it does not do:

- It does not take the deposition. In its words, "The outline is a map; the attorney drives."
- It does not predict testimony. It prepares for likely answers, but witnesses surprise.
- It does not choose questions on the fly. Follow-ups are left to the attorney's judgment in the room.